Charges for bucket storage, reads, writes, key operations and applicable network transfer are what a team should budget for when adopting Enterprise Frontier Safeguards on Claude Models on Google Cloud (Anthropic managed). The cloud provider bills these items, while Anthropic asks nothing for the beta feature itself. The transfer line deserves attention, because Anthropic accesses the Google Cloud Storage bucket from Anthropic's regions.